HTTP status 302 or 303 is the correct redirect from the `POST` form that lets a logged-in user add Sign in with Claude (beta) to their account. Status 307 is unsuitable because it sends the form's contents on to the redirect target. Check your Content Security Policy as well: if it has a `form-action` directive, add `https://auth.claude.com` to that directive.